**Questions and answers: `AllowedCallers` and `InputExamples` on a Go tool definition**

*Does a Go program need the beta client for these Claude API features?*
No. In the Anthropic Go SDK, programmatic tool calling and tool input examples are ordinary fields of `anthropic.ToolParam`. They involve no beta namespace and no beta header.

*What goes in `AllowedCallers`?*
`AllowedCallers` is the field for programmatic tool calling, and its type is `[]string`. The value `[]string{"code_execution_20260120"}` names the code execution tool as a caller.

*Is setting that field enough?*
It needs a companion. A tool with `AllowedCallers` has to be declared next to `CodeExecutionTool20260120Param` in the request's `Tools` list.

*What is the type of `InputExamples`?*
It is a `[]map[string]any`, where each map is one sample input for the tool. When the input schema has a string property called `order_id`, a fitting value is `[]map[string]any{{"order_id": "A-1001"}}`.

*Can one tool carry both fields?*
Yes. The `Tools` value below holds two `anthropic.ToolUnionParam` entries. The first is the code execution tool, and the second is a custom `lookup_order` tool that sets both fields:

```go
Tools: []anthropic.ToolUnionParam{
    {OfCodeExecutionTool20260120: &anthropic.CodeExecutionTool20260120Param{}},
    {OfTool: &anthropic.ToolParam{
        Name:           "lookup_order",
        Description:    anthropic.String("Look up an order by id. Returns it as JSON."),
        InputSchema:    anthropic.ToolInputSchemaParam{Properties: map[string]any{"order_id": map[string]any{"type": "string"}}, Required: []string{"order_id"}},
        AllowedCallers: []string{"code_execution_20260120"},
        InputExamples:  []map[string]any{{"order_id": "A-1001"}},
    }},
},
```

*How does the program learn that the tool has to run?*
A pending call to a tool that sets `AllowedCallers` shows up in the response as a `ToolUseBlock`. The request that answers it has rules of its own: it passes the container id, and its user message contains nothing except `tool_result` blocks.